**Q: I gave `claude plugin marketplace add` the https address of a repo on our self-hosted git server. Shouldn't Claude Code realize it's a repository and clone it?**

It doesn't, unless the URL matches a git form it recognizes: one ending in `.git`, one containing `/_git/`, or a `github.com` or `gitlab.com` repository URL. Every other `http://` or `https://` address becomes a `url` source, and Claude Code fetches it expecting a `marketplace.json` file. A self-hosted git host written without `.git` falls into that group.

To get a clone, append the suffix:

```bash
claude plugin marketplace add https://example.com/repo.git
```

Leave the suffix off when the address really does serve a hosted `marketplace.json`.